An engineer building a data-analysis assistant notices that his MCP client sometimes receives a finished answer from a tool and sometimes a placeholder for work still running. He has started guessing which is which by checking for missing fields.

Guessing is unnecessary under the Model Context Protocol Tasks Extension described in SEP-2663 (created 2026-04-27). The proposal adds a discriminator for results that can take more than one form: `resultType: "task"` marks a response as a task handle. It also defines a `Task` shape with three kinds of content: the task's status, any server-to-client requests that are in progress, and the final result or error. His client should branch on `resultType`, then poll and read the `Task` to learn the status and outcome. Because SEP-2663 is preserved as accepted, the current MCP specification remains the authority on exact requirements.